At the end of a summer program, a systems administrator at a museum fires off requests to take twenty interns out of the museum's organization, all at the same moment. Some succeed, while others come back with HTTP status 409.

He is using the Claude API's Remove User endpoint, `DELETE /v1/organizations/users/{user_id}`. For the failed requests, the response body shows `concurrent_membership_change` as the value of `error.details.error_code`. Remove User returns that code with status 409 when another change to the organization's members is in progress.

The remedy is to retry the request once the other change completes. He adjusts his script so that it recognizes `concurrent_membership_change`, waits for the change in progress to finish, and then sends the same DELETE request again for each intern who has not yet been removed.